**Remove Slack Channel response**

The Remove Slack Channel endpoint of the Claude Tag API (beta, Claude Enterprise organizations only) confirms a removal with a small JSON object. Its `type` is `slack_channel_deleted`. The fields `slack_channel_id` and `id` carry the same value, the `slch_` ID of the channel that was removed from Claude Tag.

```json
{
  "type": "slack_channel_deleted",
  "slack_channel_id": "slch_011CZkZmRt4vNq8sHbYw2KdX",
  "id": "slch_011CZkZmRt4vNq8sHbYw2KdX"
}
```